`/v1/sessions`, along with `/v1/agents` and `/v1/environments`, is one of three endpoints covered by the data handling terms for dynamic workflows in Claude Managed Agents, a beta feature through which an agent writes and starts programs that run many agents. Under those terms, none of the three is eligible for HIPAA. They are also not eligible for zero data retention (ZDR), with an exception for self-hosted Managed Agents under Legacy ZDR.